`for message_stream in runner:` is the outer loop of a streaming tool runner (beta) in Claude's Python SDK, and it advances one turn at a time. Inside it, a second loop reads events, and `get_final_message()` then returns the turn's accumulated message. The program closes by printing `runner.until_done()`. The `calculate_sum` tool is defined beforehand with the `@beta_tool` decorator.

```python
client = anthropic.Anthropic()
# ...
runner = client.beta.messages.tool_runner(
    model="claude-opus-5-6",
    max_tokens=1024,
    tools=[calculate_sum],
    messages=[{"role": "user", "content": "What is 15 + 27?"}],
    stream=True,
)

for message_stream in runner:
    for event in message_stream:
        print("event:", event)
    print("message:", message_stream.get_final_message())

print(runner.until_done())
```